Tomasz, a developer at a health plan, is documenting an evaluation environment. His teammate asks him to list every tool that could be called when the system codes supplies, observation or screening services, so the list can go into their internal setup notes.

Those services belong to HCPCS Level II, and the `procedure-coding` skill in the Claude for Healthcare plugin handles Level II through the `hcpcs_codes` MCP connector. That connector provides four tools:

```
search_codes
lookup_code
validate_code
list_codes
```

The list matters because the connector is required for Level II coding; the skill's README says it will not propose these codes from memory. Tomasz keeps the four names separate from the CPT side, where an optional `cpt_codes` connector has its own tools, `cpt_search_codes` and `cpt_lookup_code`. He also records that the plugin is experimental and meant for evaluation against test or sandbox systems.